**`could not be given its argument` and `is not plain data: nesting deeper than 28000 levels`**

These two phrases can appear inside a `call refused` or `result withheld` line, which Claude Code writes when it can't copy a value to or from a mod's hook that checks an action, such as a `tool.call` hook. `could not be given its argument` says that the hook never ran, so leave the hook as it is. `is not plain data: nesting deeper than 28000 levels` calls for a change: reduce the nesting in the values that the hook returns or passes on.